The tool runner, a beta SDK helper that runs tools when Claude calls them and manages the request/response cycle and conversation state, is absent from the Rust SDK. It ships in the Python, TypeScript, C#, Go, Java, PHP and Ruby SDKs for the Claude API. A Rust program uses the manual loop in its place, handling tool calls, tool results and conversation management in its own code.